To tidy a pie chart, a developer at a wine importer filters out every row that lacks a project. The slices now add up to less than the month's Claude cost, even though staff insist that they always work inside projects.

Those dropped rows hold real spend. A Usage and Cost Analytics API report grouped by claude.ai project marks usage that has no project with `null`, and some cost is listed there regardless of staff habits. Two examples are part of the cost of each claude.ai Research run and most usage from before reporting by project became available to the organization. The chart should keep the `null` row as an "unassigned" slice, and finance should decide how to handle it before charging departments. Grouping by project is in beta and limited to Claude Enterprise organizations with access to project tags.